Marco is writing the drawing code for a diagram of his team's services and wants each box to show which file it stands for. The code map template in the playground skill of the Playground plugin, from Anthropic's claude-plugins-official repository, describes how to render it. The diagram lives in an `<svg>` element whose nodes and paths are generated dynamically. Every node is a rounded rectangle with a title and a subtitle, and the subtitle carries the file path, so a box labelled "API Client" shows `src/api/client.ts` under its name. Connections between nodes are curved bezier paths ending in arrow markers, and each path is styled by its connection type, so a data flow looks different from an event.